# Two Kinds of Tool Parameter: Pydantic Model and `Context`

The mcp-builder Python guide (`skills/mcp-builder/reference/python_mcp_server.md` in Anthropic's anthropics/skills repository) shows tools built with FastMCP, the high-level framework of the Model Context Protocol (MCP) Python SDK. Its examples use two different kinds of parameter.

```python
async def example_search_users(params: UserSearchInput) -> str:

async def interactive_tool(resource_id: str, ctx: Context) -> str:
```

**The input model holds the tool's validated input.** The first function is the search tool of the guide's complete example, an async function with one argument that returns `str`. It is registered with `@mcp.tool(name="example_search_users", annotations={...})`. The annotations give the `"title"` "Search Example Users", set `"readOnlyHint"`, `"idempotentHint"` and `"openWorldHint"` to `True`, and set `"destructiveHint"` to `False`. Its argument type, `UserSearchInput`, is a Pydantic model configured with `ConfigDict(str_strip_whitespace=True, validate_assignment=True)`.

| Field | Default | Constraints |
|---|---|---|
| `query` | required | `min_length=2`, `max_length=200` |
| `limit` | 20 | `ge=1`, `le=100` |
| `offset` | 0 | `ge=0` |
| `response_format` | `ResponseFormat.MARKDOWN` | a `ResponseFormat` value |

**The context is supplied by the framework.** The guide says that FastMCP can inject a `Context` parameter automatically. A tool obtains one through `from mcp.server.fastmcp import FastMCP, Context` and a `ctx: Context` entry in its signature. The object is meant for logging, progress reporting, resource reading and user interaction.

**User interaction adds a second route for input.** The guide lists `ctx.elicit(prompt, input_type)` as the method for requesting more input from users. In `interactive_tool`, the API key is not a declared parameter. The tool runs `await ctx.elicit(prompt="Please provide your API key:", input_type="password")` inside its body and uses the returned key for the API call.